Lena types fast and sloppily. More than once, on an older Claude Code version, she mistyped a slash command, pressed Enter, and watched a different command with a similar name run instead. She took to rereading every command before submitting it.

Claude Code 2.1.236 (August 19, 2026) removed that hazard. From that version, pressing Enter on a slash-command typo reports the problem instead of running the closest fuzzy match, meaning the nearest similar-looking name. The same holds for a command that is unavailable in the current session: Claude Code says so rather than substituting another.

Shortcuts made on purpose kept working. Prefixes, the opening letters of a command's name, still run, and so do aliases, the alternative names that some commands have. Lena can confirm her version with `claude --version`.